**Porting a Claude Tag script from raw JSON to PHP and C#. Does the plugin field keep its name, and can I send extra fields alongside it?**

The spelling changes by language, and extra fields are rejected. In the Claude Tag API (beta, Claude Enterprise organizations only), a Bundle's plugins are set through `plugin_ids` in the JSON body. PHP spells it `pluginIDs`, C# `PluginIds`, Java `pluginIds` and Go `PluginIDs`, so watch the capitalization of "ID" as you port.

Update Bundle Plugins takes that one field and nothing else in its request body. Include any other field and the response is `400`. A valid body has this shape, with placeholder IDs:

```json
{"plugin_ids": ["PLUGIN_ID_A", "PLUGIN_ID_B"]}
```